**`claude-haiku-5-5` and `claude-sonnet-5-5` in meta-summarization**

`claude-haiku-5-5` (Haiku) and `claude-sonnet-5-5` (Sonnet) have separate jobs in the Python meta-summarization example of the Claude Cookbook guide "Summarization with Claude" (August 7, 2024). Meta-summarization means summarizing chunks of a text and then merging the results. Haiku writes the interim summary of each chunk, and Sonnet writes the final summary that combines them.

```python
# interim step, once per chunk
guided_sublease_summary(chunk, model="claude-haiku-5-5", max_tokens=max_tokens)

# final step
response = client.messages.create(
    model="claude-sonnet-5-5",
    max_tokens=max_tokens,
    system="You are a legal expert that summarizes notes on one document.",
    messages=[{"role": "user", "content": final_summary_prompt}],
    stop_sequences=["</summary>"],
)
```